**Quotes inside the explanation field**

A Claude judge explaining its score may quote the output it graded, and in free-text JSON an unescaped quotation mark breaks the parse. Telling the judge to "respond with only JSON" leaves this failure frequent enough to matter for an eval. Supplying a JSON schema makes the parse deterministic as long as the response's `stop_reason` is `end_turn`. The feature is structured outputs, and the schema goes in `output_config.format`.